One job is deciding which failing compliance tests to handle first, and another is writing the code that remediates a failure. Each job has its own specialized skill in Claude's connection to the Vanta security and compliance platform: List Tests for the first and Fix Test for the second. These two are the skills that the Vanta plugin for Claude starts with.